To get a new spreadsheet in Claude, you can type a request into any chat, such as "Build a campaign tracker with owners, dates, and status." You can also open the Artifacts tab (or, with the new look, "Library" and then "New"), pick the "Sheets" tile, and either describe what you need or begin from a blank sheet. Both routes create a sheet in Claude Sheets, which is in beta on Pro, Max, Ultra, Team, and Enterprise plans.